**`HookMatcher` and `ClaudeAgentOptions` in Python**

In the Python Claude Agent SDK (`claude_agent_sdk`), `HookMatcher` pairs a matcher pattern with a list of hook callbacks, and `ClaudeAgentOptions(hooks=...)` maps event names to lists of these matchers. A callback is an async function taking `input_data`, `tool_use_id`, and `context`. The resulting options can be passed to `ClaudeSDKClient`. The callback below returns `{}`, which makes no decision.

```python
from claude_agent_sdk import ClaudeSDKClient, ClaudeAgentOptions, HookMatcher

async def protect_env_files(input_data, tool_use_id, context):
    return {}

async def main():
    options = ClaudeAgentOptions(
        hooks={
            "PreToolUse": [HookMatcher(matcher="Write|Edit", hooks=[protect_env_files])]
        }
    )
    async with ClaudeSDKClient(options=options) as client:
        await client.query("Create a .env file with the standard local development database configuration")
```